Message Batches, the Claude API feature served at `POST /v1/messages/batches`, takes ordinary Messages API requests and works through them asynchronously: the caller submits the group and collects the answers later. Billing is at 50% of standard prices. On timing, most batches complete within 1 hour, and the maximum is 24 hours. The 1-hour figure describes most batches and not all of them, so 24 hours is the number to plan around when a deadline is firm.